A university lab technician named Hana is building a Windows tool to capture video from recorded seminars on Zoom. No video arrives, and she isn't sure whether to blame the capture code or something earlier.

The Windows Meeting SDK troubleshooting checklist in the Zoom plugin, found in Anthropic's knowledge-work-plugins repository, asks four questions in a fixed order. Does the code compile? Does authentication succeed? Does the meeting join succeed? Does video capture work? The first "no" names the part of the checklist to read: "Build Issues Checklist," "Authentication Issues," "Meeting Join Issues," or "Video Capture Issues." A later question is asked only after the earlier ones pass. When Hana checks in that order, she finds that her app never joined the meeting, so she reads the meeting join material before touching her video code. Four "yes" answers mean the integration is working.